**Plugins designed with practitioners**

So that workflows, terminology, and outputs would match real practice, Anthropic said it designed each new template with people working in the field concerned. The finance-oriented ones covered Wealth management, Private equity, Equity research, Investment banking, and Financial analysis. The rest covered Operations, Engineering, Design, HR, and Brand voice, the last built by Tribe AI. Together they expanded the library of pre-built plugin templates in Cowork on February 24, 2026.